The sole engineer at a pet supply marketplace has a list of ticket categories in a spreadsheet and a sample of past customer messages. He has decided to sort incoming support tickets with Claude and is looking for a place to begin building and to check the results.

The Claude Console is where he can start building and evaluating a Claude ticket routing workflow. Its address is:

https://platform.claude.com/dashboard

His historical tickets serve as the sample set for testing. A proper evaluation also needs clear thresholds, so he sets them in advance. Example thresholds are 95 percent accuracy out of 100 tests and a 50 percent average reduction in cost per classification, across 100 tests, compared with the current routing method. Connecting the router to his help desk later means wrapping the routing script in a service.